# Capacity Planning Notes for the Claude Files API

Three numbers decide how a workload fits the Claude Files API: the size of the largest file, the total volume stored, and how often stored content is sent to Claude. The Files API holds an uploaded file so that later Messages API requests can name it by `file_id` in a content block, which removes the need to upload the same file again for every call.

**Largest file.** The ceiling for one upload is 500 MB. A 40 MB engineering handbook fits easily, and a 620 MB archive does not.

**Total volume.** An organization has 1 TB of storage in all. Suppose a research team adds 300 PDFs a week at about 20 MB each. That is 6 GB a week, and the total keeps rising, because a file persists until someone deletes it or until its optional expiry arrives.

**Spend.** File operations (upload, list and delete) are free, so the 300 weekly uploads add nothing to the bill, and neither does a cleanup job that lists and deletes old files. Charges arise when a file's content is used in a message, where it is billed as input tokens.

**Lifetime.** A file that is needed only briefly can be given an expiry at upload time. In the TypeScript SDK, the `expires_in_seconds` parameter sits beside `file`:

```typescript
const temporary = await client.files.upload({
  file: await toFile(fs.createReadStream("report.pdf"), undefined, {
    type: "application/pdf",
  }),
  expires_in_seconds: 86400,
});
```

Two cautions belong in the plan. Any message that references the file after expiry fails, so the window must cover the last request that needs it. Expiry is also not a guaranteed-deletion control; the File expiration part of `https://platform.claude.com/docs/en/build-with-claude/files.md` should be read before depending on it for data handling.